A privacy policy that does not cover Zoom data usage is a common reason for a Zoom Marketplace app to be rejected. So is an advertised feature that fails to work, and so is the absence of a handler for the uninstall webhook event `app_deauthorized`. Each of the three is phrased as a "must" in the Marketplace Publishing & ISV Guide, a document in the partner-built Zoom plugin in Anthropic's knowledge-work-plugins repository.